The Data Analyst plugin's `/analyze` skill, from Anthropic, has Claude classify each data question by complexity level. A quick answer covers a single metric, a simple filter or a factual lookup. A full analysis involves multi-dimensional exploration, trend analysis or comparison. A formal report is a comprehensive investigation that includes methodology, caveats and recommendations. The classification happens in the first step of the skill's workflow, understanding the question.